**Worked Example: Four Requests to the Carbone Skill**

Consider a user who has installed the Carbone Skill from the Claude plugin marketplace. The skill is the official templating reference for Carbone, and its listing says it gives Claude complete knowledge of that declarative templating language, spanning tags, loops, conditions, formatters, aggregators and output formats. A question about Carbone templates or document generation activates it automatically. The four sample prompts from the listing each touch a different part of its coverage.

First the user writes, "Create a Carbone DOCX invoice template with line item loops and a total". Loops and aggregators are both covered topics. The listing also names two-row loop declarations and aggregation functions, which it classes as an enterprise feature.

The next question concerns a spreadsheet: "How do I use conditional formatting in a Carbone XLSX template?" Conditions fall within the skill's scope, and the listing separately mentions conditional show/hide blocks and spreadsheet formula placement.

A third request reads, "Add date and currency formatters to this Carbone template". Formatters are covered, and formatter chaining is among the techniques that the listing says the skill understands.

Finally the user asks, "Design a Carbone PPTX template that loops over slides with dynamic images." Dynamic images are one of the advanced features that the Carbone Skill covers, along with barcodes and digital signatures.